On a whiteboard at a podcast network, the plan for the back catalog has three stages. First, many workers each summarize one episode transcript. Next, a group of them sorts the summaries by theme. Last, others write listening guides. The developer is about to hand-build a coordinator that launches and tracks all of these workers.

Claude Managed Agents, which is in beta and is not available on every platform, covers this shape with dynamic workflows. A dynamic workflow is many agents working through a job's pieces in phases. It suits a team of agents or work that fans out, as the episode summaries do.

Every agent in a run uses tokens, so the session needs a budget. The budget's amount is given in cents, which means that "500" is $5. The transcripts must also be uploaded, or mounted from a GitHub repository.